A solo employment lawyer spends the morning on a dispute for a restaurant group and the afternoon on one for a software company. His worry is that facts from the morning's case will turn up in a draft for the afternoon's client.

The `litigation-legal` plugin from Anthropic's claude-for-legal repository addresses this with matter workspaces. A matter workspace keeps one client's or engagement's context separate from every other. The `matter-workspace` skill starts from the point that private practitioners, whether solo, small firm or large firm, work across many matters, and that context from one must not leak into another. It describes itself as "the thin file-management layer that makes that true."

In practice, the lawyer gives each dispute its own folder under `matters/`, created with `/litigation-legal:matter-workspace new <slug>`, and selects the one he is working on with `switch <slug>`.